**The save turn of the floor view**

The save turn of the Claude for Manufacturing floor view writes the layout into the plant profile at `profile_path`, under a heading of this form:

```
### Floor layout - <site>
```

`mapping_status` becomes `confirmed` only for rows the user confirmed, and the rest are `proposed` or `unmapped`. `Layout version` is incremented. Only that part of the profile is replaced, and every other line stays as it was. The yes given in the setup turn covers this save, so no further approval is requested.